**Simplified conformance tests in SEP-1730**

Simplified conformance tests were introduced by SEP-1730, the Model Context Protocol (MCP) SDK tiering proposal created 2025-10-29, as an interim automated way to check whether an SDK has a full set of features. A comprehensive conformance testing proposal was in progress but expected to take some time to implement. The simplified tests begin with the server feature set, for two reasons: there are many more MCP servers than clients, and the vast majority of developers using SDKs are server implementers.